Titles are the only thing that search can match for certain sessions in a Claude Enterprise organization that has a customer-managed encryption key (CMEK). A member who remembers a phrase from the middle of such a session can't locate the session with that phrase, because no index of its content exists. The sessions in question are Cowork sessions in the cloud, a group that includes cloud runs of scheduled tasks.